The customer eligibility rules for Enterprise Frontier Safeguards (EFS) apply to a platform that serves Claude to its own end customers. They cover two jobs. During onboarding, they set how the platform establishes whether a given customer is eligible for EFS. They also set how the platform serves a customer who doesn't get EFS. The rules exist because EFS isn't available through the platform to every customer it has.